**Citation points at document 2, but my last message had one document**

*Multi-turn chat on the Claude Messages API with citations enabled. Turn one attached a lease and an addendum. Turn three attached an inspection report. A citation of the report came back with `"document_index": 2`. I expected 0.*

The value 2 is correct. `document_index` identifies which document a citation refers to, and the numbering covers the whole request: take every document content block from every message, list them in order, and count from zero. In your conversation the lease is 0, the addendum is 1 and the inspection report is 2. The count does not begin again with each message.

To resolve citations in your app, build a single flat list of document blocks from the full `messages` array and look up `document_index` in that list.